The Field monitor prompt in Claude Managed Agents lays out a workflow of five numbered steps for its `claude-opus-5-6` agent:

1. Search for posts on the topic that fall in the lookback window.
2. Cluster what was found by theme.
3. Write up each cluster.
4. List the people whose posts drove the most discussion.
5. Write a dated digest page to Notion under the team's field-watch database.

The lookback window is the period that a scan covers, and it defaults to 7 days.